**If I only put `advisor` in the `multiagent` block, delegation stays off, right? Python SDK, Claude Managed Agents.**

It doesn't. With the `multiagent_20261001` type, `subagents` and `workflows` are both on by default. For an agent that does the work itself and can only consult an advisor (a model that gives it strategic guidance mid-turn), enable the advisor and disable the other two explicitly:

```python
agent = client.beta.agents.create(
    name="Backend engineer",
    model="claude-sonnet-5-6",
    system="You implement backend features end to end.",
    multiagent={
        "type": "multiagent_20261001",
        "advisor": {"type": "enabled", "model": "claude-opus-5-6"},
        "subagents": {"type": "disabled"},
        "workflows": {"type": "disabled"},
    },
)
```

Here `claude-sonnet-5-6` implements the features and `claude-opus-5-6` advises. Managed Agents is in beta; the SDK sets the `managed-agents-2026-04-01` header automatically on `client.beta.agents` calls.